**Review comments: per-customer report for linked billing**

The proposed report summarizes usage for customers on Anthropic's linked billing (beta), where the platform chooses on each request whether the customer or the platform pays. It reads the Usage and Cost Analytics API (beta).

**Grouping: approved.** Grouping by `user_profile_id` is the right way to separate customers, since each paying customer organization has one user profile. Taking token counts from the usage endpoint is also correct, because tokens are what that endpoint returns.

**Column "customer-paid tokens": change needed.** The plan treats a profile's whole token total as customer-paid. The API includes every request for a customer no matter who paid, and so does the User profiles page in the Claude Console. Requests that we resend as platform-paid after a billing error will be in that total. We need our own record of which requests were customer-paid, written when each request is sent.

**Column "our cost": use `amount`.** The plan reads `list_amount` from the cost endpoint, which is the cost at list price whoever pays, so it would count requests we never paid for. `amount` is our cost before credits and is 0 for requests the customer pays for.

**Column "customer's bill": remove.** `list_amount` is a list-price figure. A platform never sees what the customer actually pays.

**Schedule: change needed.** The job runs an hour after the day closes and marks the numbers final. This API's data typically refreshes within four hours and can take up to 24 hours. Either run the job after a full day has passed, or label early results provisional and fetch them again later.